The IDC Business Value Solution Brief for Claude Code, a study of four U.S. enterprises sponsored by Anthropic, described the pressures those enterprises faced. IDC found that they were under sustained pressure to ship software faster, modernize aging systems, and do more with the engineers they had. According to IDC, each enterprise redirected the capacity freed by Claude Code into work such as backlog, technical debt, modernization, and experimentation.